A developer at a retail company has the Admin role in a Claude Enterprise organization. His team wants Claude connected to an internal tool, and he assumes that an Admin can switch the connection on. He finds that he cannot. On Claude Team and Enterprise plans, the permissions for features and integrations belong only to Owners and the Primary Owner. Those two roles can enable native integrations, enable custom integrations, enable capabilities and enable public projects. Users and Admins can do none of the four. The developer has two routes: ask an Owner or the Primary Owner to enable the integration, or ask one of them to change his role to Owner. If he is unsure who the Primary Owner is, Settings > Account shows it.